**Answering all of Claude's tool requests in a turn**

Code that grabs the first tool request and stops would leave any others in the same assistant turn unanswered. To execute and answer every one, the Claude Cookbook's Python example of extended thinking with tools on Claude Sonnet 5.5 filters the response's blocks by type and walks through all the matches. Thinking and text blocks are skipped by the filter, and each remaining block produces one result. The line that does this in the Anthropic Python SDK is:

```python
tool_results = []
for tool_use_block in (b for b in response.content if b.type == "tool_use"):
    ...  # run the tool and append its result to tool_results
```